A fireside chat moderated by CPO Ami Vora brought together two Anthropic co-founders: Dario Amodei, the CEO, and Daniela Amodei, the President. Another presenter at the same San Francisco event was the creator of Claude Code, Boris Cherny. These appearances took place at Code w/ Claude SF 2026, the San Francisco edition of the developer conference Anthropic holds each year.